**Who is asked before Claude double-clicks a file?**

Nobody is, unless your code does the asking. In Claude's beta computer toolset for the Python and TypeScript SDKs, implementing a tool such as `double_click` in your driver, the class that operates the desktop, is enough to make it available: implemented tools are on by default. The SDK shows no approval dialog of its own and never contacts a person. Supply no approval function and every call goes through, including every click. To put a human in the path, write a function that prompts them and pass it as `confirm`. The SDK then runs whatever that function approves.